The Claude API memory tool has a built-in tool description that already instructs Claude to keep its memory directory organized, so repeating this is unnecessary by default. If cluttered files appear anyway, reinforce it with a note in your prompt:

```text
Note: when editing your memory folder, always try to keep its content up-to-date, coherent and organized. You can rename or delete files that are no longer relevant. Do not create new files unless necessary.
```